**What do I actually lose if I skip the shutdown and just rename?**

*Experienced with Postgres, newer to self-hosted Claude Managed Agents on Kubernetes. Stopping every component for two `ALTER DATABASE` statements feels heavy.*

Session files are what's at risk. If you swap in the restored database while components are still up, sessions created since the backup can lose their files before you get to copy them. A restore leaves those sessions without their `/workspace` files unless you copy the files out.

Work in this order:

1. In every environment, stop the dispatcher, which manages sandboxes, and end the sandbox pods.
2. Stop the servers.
3. Rename the current database to `<database>_upgraded` and `<database>_restored` to `<database>`.